The Blender connector links Claude to the scene that is currently open in Blender. It reaches that scene through Blender's Python API, which lets Claude read the scene's contents and work with them directly. Someone with a project open can ask Claude about the objects, materials or node setups in it, and Claude answers from the scene itself. Blender has to be running on the same machine as Claude, so the connector requires Claude Desktop instead of claude.ai in the browser.